`display_name` is not unique among Claude Tag Bundles, the resources in Anthropic's beta organization API that hold Plugins, repository access, credentials and domains. Two Bundles can share it, so sending a Create Bundle request (`POST /v1/organizations/claude_tag/bundles`) again creates a second Bundle. After a timeout or a 5xx error, the caller should wait briefly and then list the Bundles before sending the request again.